**Message threads on `POST /v1/messages`**

Message threads (beta) run on the ordinary Claude Messages API endpoint. A request joins a thread by including one extra body field, `thread`, and the beta header:

```
POST /v1/messages
anthropic-beta: message-threads-2026-08-12
```

```json
"thread": {"type": "create"}
```

The header belongs on every request of the thread, later turns included. What comes back is the usual message object, and the server keeps the conversation for a short time so that the next request can send only new messages.